`access_policies` in a bootstrap response is the per-user layer of the manifest key with the same name in the Claude for Office add-in. A bootstrap response is the JSON that an organization's own endpoint returns to the add-in at startup. The value is a native JSON array of allow/deny statements, and it must be passed as a real array, not as a string. For the user concerned, it replaces the manifest's array and does not add to it, so org-wide statements need to be repeated in the response.